An automation engineer writing a shell script wants to call a single tool of the healthcare plugin's contracts engine and read the answer, without opening a whole protocol session. One of her inputs is long contract text full of quotation marks.

The documents server in anthropics/healthcare has a CLI mode for this. Run from the `skills/contracts` directory:

```
node ../../servers/documents/src/index.mjs <tool> '<json-args>'
```

This performs one tool call without MCP. The result JSON goes to stdout; on error, the process exits 1 and writes to stderr, so her script can branch on the exit code. A bare invocation, with no tool named, runs MCP over stdio instead.

For the awkward text, she uses the form `<tool> -`, which reads the JSON from stdin. The engine's workers send document text this way so that it needs no shell escaping.